**How the `zoom-general` router treats conflicting signals**

The `zoom-general` routing reference in the partner-built Zoom plugin (anthropics/knowledge-work-plugins) expects that conflicting signals in a developer query do not fail hard. Signals are intents detected from keywords in the prompt. The router instead produces warnings and preserves its guardrails, such as the rule that SDK embed or custom-video requests should not fall back to REST. One conflict check from the TypeScript example, where `s` holds the signals:

```ts
if (s.meetingCustomUi && s.customVideo) {
  warnings.push('meeting UI intent and custom video intent both detected; prefer Meeting SDK Component View unless the user explicitly wants a non-meeting session');
}
```